**My plan was to let in any token with the right `aud`, since only our self-hosted Claude Managed Agents server can sign one. Good enough?**

No. A correct audience says nothing about whether this particular agent should have access, because the author of any agent can ask for a token for your receiver's audience. Your MCP server or gateway has to check an access rule too, and accept the request only when a rule allows the token's `agent_id` claim. That claim is the agent's ID in the API, such as `agent_011CYm1BLqPXpQRk5khsSXrs`, and it is what each agent's rules should be based on.

Subagents are easy to miss here. Allowing an agent does not cover the subagents that it uses, so write rules for their own IDs.